**Leftovers from a weekend of load testing**

While stress-testing a crossword generator, a developer created hundreds of throwaway Claude Managed Agents sessions with `async_tools` set to `{"type": "enabled"}`, so the agent could chat while slow grid-filling tools ran. He expected them to disappear like one-off requests, yet the transcripts are all still there on Monday.

This is how Managed Agents handles data. Sessions are stateful resources, and their transcripts persist until you delete them. His test harness should delete what it creates if he doesn't want to keep it.

Async tools, in beta on select models under the header `managed-agents-2026-04-01`, are not eligible for zero data retention (ZDR). A single exception exists: self-hosted Managed Agents under Legacy ZDR.